`toReadableStream()` is a method on the stream that `client.messages.stream()` returns in the Claude TypeScript SDK. Wrapped in a `Response`, it sends Claude's streamed output from the server to a web page, which reads it with `MessageStream.fromReadableStream(res.body!)` and needs no API key. All events travel along, thinking and tool calls among them. A server should send just the text if its users are not meant to see those.

```typescript
// Server
const stream = client.messages.stream({
  model: "claude-opus-5-6",
  max_tokens: 64000,
  messages: [{ role: "user", content: "Write a story" }],
});
return new Response(stream.toReadableStream());

// Browser (res is the server's response)
const relayed = MessageStream.fromReadableStream(res.body!);
```